Anthropic's data-file question set is 25 aggregate questions over a 1,862-row slice of a public liquor-sales CSV, graded by exact match. It compares two approaches: placing the data in the model's context, or uploading the CSV through the Files API and using the `code_execution_20260120` tool. With in-context data, Claude Sonnet 5 got 6, 7, and 7 of 25 right over three runs, a mean of 26.7%. Thinking was disabled because the in-context approach could not complete at the default, and output was capped at 4,000 tokens.